A new hire at a pet-supplies retailer inherits the test suite for a shopping assistant built on the Claude API. A comment at the top says "mirrors production," and she wants something firmer than a comment.

The check is a diff between the eval's configuration and what actually ships, covering five items:

1. the system prompt
2. the tool definitions
3. the model version
4. the sampling parameters
5. the scaffolding, meaning the code around the model call, such as templates, step budgets and retry policy

She should compare the real code and config on both sides instead of trusting a description of them. Any difference means the scores belong to another setup than the one shoppers use. The eval runner must also call the app's real entry point, because a re-implemented call silently measures something different.